The lastminute.com listing in the Claude marketplace has a Tools list with a single entry, `search_flights`. The listing's description is broader than that one name: it says users can search, compare and book flights, hotels and dynamic packages (flight + hotel) through Claude. No other tool is named alongside `search_flights`.